**Briefing for Plant Teams: Questions About Claude for Manufacturing**

*What is it?*
It is the manufacturing plugin on the claude.com plugin marketplace. According to its listing, it supplies skills for diagnosing breakdowns, reporting the morning numbers, quoting make-to-order jobs from drawings, writing nonconformances and 8Ds (eight-discipline problem-solving reports), and merging exports and systems into a single dataset.

*Which skills are named?*
The listing includes `data-consolidate`, `daily-production-report`, `customer-inquiry-intake`, `custom-connector`, `breakdown-to-next-report` and `breakdown-diagnosis`.

*What matters to the people who handle customer requests?*
The `customer-inquiry-intake` skill reads an RFQ, or request for quotation, in the form in which the customer sent it. That might be a forwarded thread, a phone photo of a marked-up print, an export from a portal, a spreadsheet or a drawing package in PDF.

*What do production supervisors get?*
The `daily-production-report` skill produces the morning report. It sets output against plan at the level of line, cell and product. For OEE (overall equipment effectiveness), it shows availability, performance and quality separately. Its downtime log is ranked by minutes and by another measure as well.

*What happens with a system whose vendor offers no MCP connector?*
MCP stands for Model Context Protocol. Where a manufacturing system has no vendor MCP, `custom-connector` is the skill that gets the plugin talking to it. The skill proceeds in order through a seven-tier access ladder. Vendor MCP is the first tier and community MCP the second, followed by a scoped API wrapper in third place and a read-only database view in fourth.